Does a parser written for one current version of Claude's code execution tool need new block types after a version change? It does not, since all three current versions (`code_execution_20250825`, `code_execution_20260120`, `code_execution_20260521`) send back the same documented response blocks. What changes is a single value in the request's tool definition, the `type` string. In this Python SDK call, editing that string selects another current version:

```python
client = anthropic.Anthropic()

response = client.messages.create(
    model="claude-opus-5-6",
    max_tokens=4096,
    messages=[{"role": "user", "content": "Compute the median of 3, 9, 14 and 20"}],
    tools=[{"type": "code_execution_20260521", "name": "code_execution"}],
)
```